**Handoff note: the Claude Mythos 5.2 browser pilot**

You are inheriting a Python agent that checks prices on supplier websites. It uses the browser toolset, one of the beta browser and computer use SDK toolsets, which connect Claude to a browser or desktop through the Messages API. The open question is where to host it.

*The constraint.* The pilot runs Claude Mythos 5.2, and no model is listed on fewer platforms for these toolsets. It appears in four places:

- the Claude API
- Claude Models on Google Cloud (Anthropic managed)
- Claude Models on Google Cloud (Google managed)
- Microsoft Foundry (hosted on Anthropic)

*What those four share.* They have one list of 14 models, so a move among them keeps every model option open. By family, the list holds Fable 5, 5.1 and 5.2; Mythos 5, 5.1 and 5.2; Opus 4.8, 5, 5.5 and 5.6; Sonnet 5, 5.5 and 5.6; and Haiku 5.5.

*Google Cloud.* The infrastructure group is still debating Anthropic managed versus Google managed. Model support can't settle that debate, because each offering matches the Claude API's 14 models through the Messages API. Let them decide on other grounds.

*AWS.* Someone proposed consolidating there. Claude Mythos 5.2 is missing from the Amazon Bedrock list and from the Claude Platform on AWS list alike. If staying in the Mythos family matters more than the version, Amazon Bedrock is the AWS option, with Claude Mythos 5.1 and Claude Mythos 5. Claude Platform on AWS lists no Mythos model for the toolsets.

*Your first task.* Confirm whether the pilot depends on version 5.2. If it does, choose among the four platforms above. If it doesn't, Amazon Bedrock with Claude Mythos 5.1 or Claude Mythos 5 becomes a candidate.